**Q: One of my engineers pasted a Claude Code error mentioning our "team's shared budget." Is that Anthropic cutting us off?**

The ceiling is one that an admin in your organization set. "You've hit your individual spend limit", "org's monthly spend limit", and "team's shared budget" all mean the request would have been billed to usage credits, and those credits have reached a configured spend limit.

To unblock the engineer, open **Organization settings > Usage** at claude.ai/admin-settings/usage and raise the specific limit named in the message. If the message also gives a plan reset time, the engineer has the alternative of waiting until that time.